**Is deleting a double-check rule the only fix?**

*I get that "verify twice" is dated, but some verification is needed before money moves. Middle ground?*

Narrow the rule instead of removing it. Claude Code's `/claude-api prompt-audit` did that in Anthropic's support-desk example for Claude Opus 5:

```text
-After any refund or escalation, verify twice before submitting: re-fetch
-the order, re-check every figure in your reply against the fresh lookup,
-and review the reply a second time for errors.
+Before submitting a refund or an escalation, re-fetch the order and confirm
+every figure in your reply matches the fresh lookup.
```

The new version still requires a fresh order lookup and a match on every figure. What disappears is the "verify twice" wording and the second review of the reply.